Once a credential has appeared in a chat transcript, the fact that no one used it does not make it clean again. So when someone pastes one into the conversation, the prescribed response is to say directly that it needs rotating. Better still, it should never enter the chat at all, whether pasted, typed or read back as a copy check. This rule is set for Claude by the custom-connector skill of the Claude for Manufacturing plugin, in Anthropic's claude-plugins-official repository.